Before a request goes to an organization's proxy through a Claude Enterprise MCP tunnel, the proxy's server certificate is validated against the organization's certificate authority (CA). Claude's requests are directed solely to tunnels owned by that organization, and tunnel access is restricted so that Anthropic is the only sender. These three duties make up Anthropic's side of the shared responsibility model for the tunnel.